A freelance journalist already pays for a transcription subscription and wonders whether using it through Claude means a second account or a different allowance. With the Scriptivox plugin, it does not need a separate account, because the plugin uses his own Scriptivox account. At the moment of connecting, he makes two choices. The first is what the work draws on: either his Scriptivox plan, which carries the same minutes and limits as on the Scriptivox website, or his API credits. The second is how much Claude may do. If he picks the plan, the transcription minutes he has on the website are the same ones available in the Claude chat.